Which integrations a server for Claude suits depends on where that server runs. The Model Context Protocol (MCP), the open standard behind Claude's connectors, allows two locations. If the server runs on the device of the person using it, the type is called local MCP. If it lives on the internet instead, the type is called remote MCP. A developer picks between them by looking at what Claude needs to reach.